An adviser to a legislator is preparing a briefing on whether dangerous hacking ability in AI is spreading. She needs a named example, and she needs to attribute it correctly.

One example comes from an Anthropic article dated September 29, 2026, titled "GLM-5.3 and the spread of advanced cyber capabilities." Anthropic makes two claims about the model GLM-5.3. The first concerns capability: GLM-5.3 can autonomously build end-to-end cyber exploits. The second concerns its release: unlike other frontier models, it was released without meaningful safeguards to limit misuse. The contrast Anthropic draws with other frontier models is about those missing safeguards. In her briefing, the adviser should present both statements as Anthropic's assessment as of that date.